"We called the API, so why is there no new bucket in AWS?" asks a backend developer at a pet grooming booking service. He expected one request to Anthropic to produce storage in the company's cloud account.

His request registered a bucket for customer-owned storage, part of Enterprise Frontier Safeguards (EFS, in beta) on Claude Platform. Customer-owned storage keeps a workspace's Sealed Safety Data in a bucket in your own cloud account. Registering through the Admin API tells Anthropic which Amazon S3 bucket you plan to use, and it produces an External Storage. That object is Anthropic's record of the bucket, and the bucket itself is a separate thing. The bucket, its KMS key and its IAM roles still have to be created in the AWS account, and the setup file for that work comes from the Claude Console.